**Is there a separate indexing step before I can get citations?**

*Coming from search engines, I expect to build an index first. What's the flow for citations on the Claude API?*

The flow has three stages, all driven by your Messages API request.

1. You include documents as PDFs, plain text or custom content, and set `citations.enabled=true` on each one.
2. The API chunks them. PDF text is extracted and split into sentences, plain text is split into sentences, and custom content blocks are used as they are.
3. Claude responds with citations that reference specific locations: page ranges for PDFs, character ranges for plain text, and block ranges for custom content.

Only text can be cited, and a request cannot mix citation-enabled documents with documents that have citations off.